**An empty POST that lists a workspace on a telemetry destination**

No JSON payload is needed to add a workspace to a telemetry destination on the Claude API, since both IDs are part of the URL. The curl command below sends `Content-Length: 0`, sets `anthropic-version` to `2026-10-21`, and authenticates with `$ANTHROPIC_API_KEY` as a Bearer token.

```bash
curl https://api.anthropic.com/v1/organizations/telemetry_destinations/$DESTINATION_ID/workspaces/$WORKSPACE_ID \
    -X POST \
    -H 'Content-Length: 0' \
    -H 'anthropic-version: 2026-10-21' \
    -H "Authorization: Bearer $ANTHROPIC_API_KEY"
```

The endpoint it reaches is Add a Telemetry Destination Workspace.